# Troubleshooting in-app AWS sign-in (Claude Desktop on 3P with Amazon Bedrock)

These entries cover deployments where users reach Amazon Bedrock by signing in to IAM Identity Center from inside Claude Desktop, configured through the four `inferenceBedrockSso*` keys.

**The app does not connect, and the log names missing keys.**
`inferenceCredentialKind`, the key that explicitly selects the credential type, is set to `interactive`, but only some of the four keys are present. The app regards this configuration as invalid and stays disconnected until the keys named in the logged error are supplied.

**The app uses a different credential, or reports that no credential is configured.**
An incomplete set of the four keys produces this result when `inferenceCredentialKind` is not set. The app falls back to whichever other credential the configuration provides, and it reports that none is configured when there is no other. Add the missing keys.

**A Sign in again prompt appears.**
The stored IAM Identity Center token has expired or been revoked. The user clicks the prompt, and the AWS access portal reopens in the browser.

**Test connection reports that it cannot run.**
The test sends its request through the app's Claude Code runtime, and the app has not finished downloading that runtime. Wait a moment and try again. Deployments that use a named AWS profile behave the same way.

**A Code session in WSL does not start.**
Check the version first. In-app AWS sign-in works in Code sessions in Windows Subsystem for Linux (WSL) in Claude Desktop 20.10192.0 or later, and earlier versions can refuse to start them. Then confirm that the WSL distribution mounts the Windows drive, which is the default, because Claude Code in the distribution reads the credentials file from that drive.